**Q: A teammate says a Claude Managed Agents session has to go quiet until every tool result is back. True? Our users like to send follow-up messages while an export job grinds away.**

That isn't a fixed limitation. Managed Agents, which is in beta, has async tools for this situation: the agent keeps working, and keeps answering messages, while slow tool calls are still running.

You opt in with `async_tools` when you create the session, so the setting belongs to the `POST /v1/sessions` step that happens on every run. Your client has a responsibility in return. The session streams events to you, and you answer each tool call as its event arrives. For your export job, that lets the agent reply to a follow-up message while the call is outstanding.